**Q: People say "Google Cloud" and "Foundry" support programmatic tool calling. Which offerings does that mean, exactly?**

On Google Cloud, the listed offering is Claude Models on Google Cloud (Anthropic managed). On Microsoft's side, it is Microsoft Foundry (hosted on Anthropic). Both provide programmatic tool calling, in which Claude calls your tools from code in a code execution container, through the Messages API, and their model support matches exactly. The shared list is Claude Fable 5.2, 5.1, and 5; Claude Mythos 5.2, 5.1, and 5; Claude Opus 5.6, 5.5, 5, 4.8, 4.7, 4.6, and 4.5; Claude Sonnet 5.6, 5.5, 5, and 4.6; and Claude Haiku 5.5. Neither offering lists Claude Mythos Preview for the feature.